**How to add your own per-edit warnings to the security-guidance plugin**

Each time Claude writes to a file in Claude Code, the security-guidance plugin scans the new content for risky strings. You can extend that scan with rules of your own. The patterns file is one of two extension points; the other is a Markdown guidance file for the model-backed reviews. Both only add checks, and neither can switch off a built-in one.

**Step 1: Pick a format.** The plugin reads `.claude/security-patterns.yaml`, `.claude/security-patterns.yml` and `.claude/security-patterns.json`, all with one schema. The two YAML forms work only if PyYAML is importable, and the plugin does not install it for you. JSON works on any Python install.

**Step 2: Create the file with a top-level `patterns:` list.**

```yaml
patterns:
  - rule_name: internal_api_key
    substrings: ["sk_live_", "AKIA"]
    reminder: "Hardcoded API key prefix. Load credentials from the secret manager."
```

**Step 3: Name the rule.** `rule_name` is a string, and it is the identifier displayed in the warning.

**Step 4: Define the match.** Provide one of two fields. `substrings` is a list of literal text to look for, as in the rule above. `regex` is a string holding a Python regular expression, matched against the edited content.

**Step 5: Write the warning.** `reminder` is the text appended to Claude's context when the rule matches. It is capped at 1 KB, so say what is wrong and what to do instead.

Custom rules run as deterministic string matches next to the built-in patterns, with no model call. If Claude writes `AKIA` into a file, the check runs after the edit lands and the reminder is added to Claude's context for its next step. A given warning fires once per pattern per file per session.